The native installer is one of two fixes for a Claude Code install broken by npm 12, which by default skips the postinstall step that places the binary. The order is: install Claude Code with the native installer, then uninstall the npm package, `@anthropic-ai/claude-code`. The installer's shell command is:

```bash
curl -fsSL https://claude.ai/install.sh | bash
```

After the switch, updates don't use npm, so `Error: claude native binary not installed.` doesn't come back. The other fix is to stay on npm and allow the step.